An agent might need a larger `max_tokens` on one turn, or want to switch `stream` on partway through a conversation. On a Claude API message thread (beta), neither change requires starting a new thread. `stop_sequences`, `metadata` and `service_tier` can also differ between requests, as can other fields that the message thread rules don't name. Parameters with this freedom are called free fields.